**`tools.py`: MongoDB Atlas setup**

`tools.py`, a module of the `mongodb_on_cma` package in Anthropic's claude-cookbooks repository, handles MongoDB Atlas setup for the cookbook "Fraud Review Agent with MongoDB Atlas and Claude Managed Agents". It seeds the collection, creates the vector index and the Atlas Search index, and waits until those indexes are queryable and synced. A preflight is also part of the module. Despite its name, `tools.py` does not define the agent's custom-tool handlers, which are written inline in the notebook.